A cardiology clinic coder reads "myocardial infarction" in a chart and does not remember the candidate codes. Her old habit of scrolling a long list keeps surfacing headings that cannot go on a claim. The `search_codes` tool of Claude's ICD-10 connector suits this case. It finds diagnosis or procedure codes by description, so she can ask Claude, "Search for all myocardial infarction diagnosis codes that are valid for billing." By default, description searches return only HIPAA-valid codes and leave out category headers, the grouping codes that cannot be billed. The same tool accepts an exact code or a prefix when she wants to explore a code family: "E11" brings up Type 2 diabetes codes, and "0DT" brings up gastrointestinal resection procedures.